A contractor's Windows meeting recorder compresses each incoming frame and uploads it the moment it arrives. In testing, video comes in late and pieces go missing.

The likely cause is where the work happens. The Zoom plugin's raw video capture guide for the Zoom Windows Meeting SDK quotes the official documentation: "Do not perform heavy operations from within the raw data callbacks." The quoted warning continues that doing so "may cause delayed or lost data."

The SDK delivers each frame through `onRawDataFrameReceived`, and the guide marks two operations as mistakes inside it. Encoding to H.264 blocks the callback, and saving to the network is too slow:

```cpp
// DON'T: Heavy processing here
// EncodeH264(data);  // Blocks callback!
// SaveToNetwork(data);  // Too slow!
```

The contractor should move both steps to a separate thread, so the callback only copies the frame to a queue and returns.